"Browsers already trust this root, so Claude should too," reasons a developer at a wedding-planning marketplace who is linking Claude to the vendor-availability tools. He prepares to submit the well-known root behind the company's website certificate.

That root cannot be the certificate authority (CA) of an MCP tunnel in Claude Enterprise. Anthropic refuses a publicly trusted root, because the required type is a private, self-signed root. His fallback idea, an intermediate CA from the company's internal hierarchy, misses the same type requirement but behaves differently: the upload shows no error, and then each request fails when the tunnel has no other CA. What he needs is a private root that signs itself and is dedicated to the tunnel, supplied as one PEM-encoded certificate of at most 8 kB.